**Billing stopped for our earliest linked customers right after we disabled operator-only authentication. Newer ones with their own tokens are fine. Why the split?**

Check whether those early customers approved only `org:billing_attribution`, the deprecated scope for Linked billing (a beta feature of Claude Platform OAuth). Once operator-only authentication is turned off, only customers' own access tokens can bill. A customer who approved only the deprecated scope has no such token and could be billed only as your app's operator service account, so billing them stops.

The `access_token` from their code exchange is no substitute, since it isn't their own access token. To give them tokens, turn on `billing:attribution` and **Offline access** on the **Permissions** tab, confirm that the app has a default workspace, and have each one approve again with `billing:attribution offline_access`.